The `anthropic_beta_memories` data source of the Anthropic Terraform provider lists the memories in a memory store and accepts five optional arguments: `betas`, `depth`, `max_items`, `path_prefix` and `view`. They are set alongside the required `memory_store_id`. What the data source finds is returned in `items`, a read-only attribute list.

```hcl
data "anthropic_beta_memories" "example" {
  memory_store_id = "memstore_..."
  path_prefix     = "/notes/"
  depth           = 1
  max_items       = 10
  view            = "basic"
}
```